A brand protection manager at a US footwear company knows how American courts weigh lookalike names but must now brief her team on a European launch. The `/ip-legal:clearance` trademark skill in Anthropic's claude-for-legal repository describes the EU standard under Art. 8(1)(b) EUTMR as global appreciation: all relevant factors are assessed holistically through the eyes of the average consumer. The skill names four key differences from US multi-factor tests. Phonetic similarity gets greater weight. Translation equivalents, meaning the mark translated into EU languages, are treated as standard. "Likelihood of association" counts beyond confusion about source. The distinctiveness of the earlier mark also carries more weight. Because the US and EU assess confusion differently, the skill tells Claude to apply the framework that fits the jurisdiction, and the assessment itself remains for an attorney.